**Q: No orchestrator here, just a fixed set of Claude Code self-hosted runners. How do I chart throughput?**

If the runners outlive their sessions, meaning `--drain-grace-sec` is above `0`, take the rate of sessions started across the fleet:

```text
sum(rate(claude_code_self_hosted_runner_sessions_started_total[5m]))
```

That query doesn't suit a one-shot fleet, where each runner uses `--capacity 1` with the default `--drain-grace-sec 0` and exits moments after its one session ends. There the series has the same scrape-window problem as the end-of-session counters (completed, failed and interrupted), so rely on the queued-sessions count instead. Backlog is visible on the environment's **Activity** tab on the **Cloud environments** admin page. Self-hosted environments for Claude Code are in public beta on Team and Enterprise plans.